People type the way they think, in fragments. A developer bridging an open-source project's community chat to an agent planned to disable the input box after each message until a reply came back.

Message queuing in Claude Managed Agents suits chat bridges with rapid follow-ups and removes the need for that lock. The server queues user events and the agent handles them in order. In this TypeScript sketch, `openStream` and `sendMessage` are the bridge's own helpers for opening the session's event stream and posting a `user.message`:

```ts
const stream = await openStream(sessionId);
await sendMessage(sessionId, "Summarize the README");
await sendMessage(sessionId, "Actually also check the CONTRIBUTING guide");
await sendMessage(sessionId, "And compare the two");
```

Reading that stream yields a response to all three as a coherent turn. The stream opens first because it delivers only later events. A session at `budget_reached` rejects new messages with a 400, as does one at `requires_action`, where async tools usually lift the restriction.